# Four commits that build an agent team with `ant apply`

This history follows a repository whose Claude API resources are files reviewed like code. The tool is `ant apply`, from `ant` CLI 1.30.0 or later, which manages agents, environments, skills, memory stores, deployments and vaults. Applying a new file creates its resource, and applying an edited file updates it.

**Commit 1: add a reviewer.** The `agents/` directory tells the command that `agents/reviewer.md` is an agent. Configuration sits in the frontmatter, and the body is the system prompt.

```markdown
---
name: Code reviewer
model: claude-opus-5-6
---

You review pull requests for correctness, security, and readability.
```

**Commit 2: add a skill.** `skills/pr-summary/SKILL.md` carries a name, a description and Markdown instructions.

```markdown
---
name: pr-summary
description: Summarize a pull request's changes and risks in the team's review format.
---

# PR summary

List what changed, why, and anything a reviewer should look at closely, in three short sections.
```

The reviewer's frontmatter gains the relative path of the skill's directory:

```yaml
skills:
  - ../skills/pr-summary
```

**Commit 3: add a lead.** `agents/lead.md` gets frontmatter that lets it delegate to the reviewer. A path in `predefined_agents` works only from CLI 1.40.0, so the team upgrades.

```yaml
multiagent:
  type: multiagent_20261001
  subagents:
    type: enabled
    predefined_agents:
      - ./reviewer.md
```

**Commit 4: schedule the work.** Three more files arrive: `environments/cloud.yaml`, `memory_stores/review-notes.yaml` and `deployments/nightly.md`. The project now has six, and a single command from the repository root handles them all:

```bash
ant apply .
```

Afterwards `claude-lock.json`, the lockfile of created resource IDs, holds an entry for each file and goes into the same commit.